**Before I commit to this: can I run Claude Managed Agents with GitHub repos on AWS or Google Cloud, and do session transcripts disappear when a session ends?**

It runs on three platforms, and is in beta on each: the Claude API, Claude Platform on AWS, and Claude Models on Google Cloud (Anthropic managed). The beta header is `managed-agents-2026-04-01`, and GitHub access is part of that beta.

Transcripts do not disappear on their own. A session is a stateful resource, and its transcript persists until you delete it. Managed Agents is also not eligible for zero data retention (ZDR). There is one exception: self-hosted Managed Agents under Legacy ZDR.